**Which tools does the MagicSchool connector expose?**

One. The Claude marketplace listing for the MagicSchool Connector, titled MagicSchool AI, names a single tool:

```
import_document_to_resource_library
```

The tool's name matches what the connector is for: saving teaching content into an educator's MagicSchool Resource Library. The listing names no tool for searching, reading or exporting, and it describes the connector as import-only, able to save new content that you choose to send but unable to retrieve existing MagicSchool documents or Resource Library items. The connector is available only when your organization has enabled it.